The Monta plugin for Claude, used to operate EV charging infrastructure through the Monta API, includes four skills and six commands. The skills are `monta-api`, `monta-charger-troubleshooting`, `monta-charging-operations` and `setup`. The commands are `/charge-point`, `/charge-points`, `/charger-report`, `/charges`, `/diagnose` and `/help`. A connector named Monta API is also part of the package.